**Q: I was told Claude's SDK only retries a refusal if it comes with a credit token. True for plain, non-streaming calls? And what if every model says no?**

A: That rule doesn't hold for non-streaming requests. There, the client-side refusal fallback middleware (beta) retries every refusal on the next entry of your fallback list, token or no token. The token matters on streaming requests, where some refusals without one are returned to you. When a non-streaming call reaches the end of the list and the final model has refused too, you receive that last refusal unchanged. Your code should therefore still check for `stop_reason: "refusal"` after the call returns.